`$client->beta->vaults` groups the vault calls of Claude Managed Agents (beta) in the Anthropic PHP SDK. A vault stores credentials for MCP (Model Context Protocol) servers. On the vault itself, `create` makes one and `archive($vault->id)` archives it. For the contents, `credentials->create` adds a credential and `credentials->update` rotates one that is already stored.

```php
$vault = $client->beta->vaults->create(
    displayName: 'Alice',
    metadata: ['external_user_id' => 'usr_abc123'],
);

$client->beta->vaults->archive($vault->id);
```